**Three teams, three quality settings in Claude latency optimization**

Three teams use `/claude-api latency-optimize` to shorten waits in applications built on the Claude API. Each ends up with a different treatment of quality. An *eval* here means the project's own test that scores answer quality.

**The recipe assistant team accepts the defaults.** These are *No extra cost*, which holds total cost per task at or below today's, and *No drop* in quality. The team expects a short list of cautious experiments, but *No drop* does not narrow the testing. Every change that fits is tried. The setting acts afterward as a filter: only changes scoring at least as well as today on the eval, allowing for normal run-to-run noise, are kept.

**The tagging tool team selects *Allow a quality drop*.** Faster changes that score lower, as a smaller model or lower effort might, stay in the results. Each is reported with its score and time beside those of today's setup. The workflow does not pick the acceptable trade. The developers choose what to apply.

**The hackathon team has no eval.** The quality question is skipped, because neither answer could be checked. The team is told: "No eval, so quality can't be checked. I'll label results 'quality not checked'." Their timings carry that label.

The first two teams differ in which results are kept. The third team differs in what can be known, since it has speed numbers and no score to place beside them.